**Q: How do I say which billing group a Claude Code session belongs to? We're behind a Claude apps gateway.**

Use the `attributionProject` setting. Claude Code 2.1.327, from November 17, 2026, added support for naming a session's billing group with it. The feature has a condition on the gateway side: it is for Claude apps gateways that set `admin.billing_group_tag`. Two pieces are therefore involved. The gateway sets `admin.billing_group_tag`, and the `attributionProject` setting names the session's billing group. Before relying on it, ask your gateway admin whether that tag is configured, and run `claude --version` to check your installed version.